The matter-workspace skill belongs to the employment-legal plugin (the Employment Counsel Plugin) in Anthropic's claude-for-legal GitHub repository. It creates, lists, switches, closes and detaches matter workspaces, where a workspace holds the context of one client or engagement apart from every other. The skill calls itself a thin file-management layer. Its audience is multi-client practitioners in private practice, whether solo, at a small firm or at a large firm, and its job is to stop context from one client engagement leaking into another.